**An engineer is leaving our company. Does her Claude Code API key keep working after we remove her account from the organization?**

It stops working. When someone signs in to Claude Code with a Claude Console account, Claude Code mints a per-user API key for them in the organization's Claude Code workspace. That key stops working if its owner is removed from the workspace or from the organization. A workspace key is different on this point, so don't assume that removing her has the same effect on those.

Her replacement gets a key by signing in to Claude Code. You cannot create keys in the Claude Code workspace manually from the Console.